**Network settings for a Managed Agents cloud sandbox: package installs, MCP servers, plus one API host of ours. Field names?**

All of it goes into `config.networking` when you call `POST /v1/environments` in Claude Managed Agents (beta `managed-agents-2026-04-01`). Set `type` to `"limited"`, set the booleans `allow_package_managers` and `allow_mcp_servers` to true, and list the specific hosts you want to permit in the `allowed_hosts` array:

```json
{
  "name": "restricted-env",
  "config": {
    "type": "cloud",
    "networking": {
      "type": "limited",
      "allow_package_managers": true,
      "allow_mcp_servers": true,
      "allowed_hosts": ["api.example.com"]
    }
  }
}
```

Replace `api.example.com` with your own host. If no specific host is needed, leave `allowed_hosts` out and send `{"type": "limited", "allow_package_managers": true, "allow_mcp_servers": true}` as the `networking` object.